**My Java service posts the user's request in one method, and a second method connects to the SSE feed a moment later. Parts of the agent's output never show up. Claude Managed Agents bug?**

The cause is your ordering. The session's SSE (server-sent events) stream in Claude Managed Agents (beta) delivers only events that occur after it opens. Whatever happens between your send and your connection is missed on that stream. Use the stream-first order, which means opening the stream and then sending the message:

```java
try (var stream = client.beta().sessions().events().streamStreaming(session.id())) {
    client.beta().sessions().events().send(session.id(), EventSendParams.builder()
        .addEvent(BetaManagedAgentsUserMessageEventParams.builder()
            .addTextContent("Summarize the repo README")
            .build())
        .build());
    for (var event : stream) {
        // handle each event
    }
}
```

Iterating the stream directly with for-each needs Java SDK 3.3.0 or later.